**Fields of `BetaBrowserFindInput`**

`BetaBrowserFindInput` is the input object for the `find` action in the Claude API's beta browser toolset, and it has two fields. `query` is a required string containing the natural-language description of the element or elements to find. `tab_id` is optional, accepts a string or null, and identifies the browser tab to search.

```json
{
  "query": "search bar",
  "tab_id": null
}
```